`Sign in again to take your previous account or API key off the config file.` is a warning that Claude Code can show after a sign-in. It means that an account you were signed in with earlier may still be stored in `~/.claude.json`. If a Console login created an API key on Linux or Windows, that key may still be in the file too. To fix it, sign in once more from your shell:

```bash
claude auth login
```

For a Console account, add the flag:

```bash
claude auth login --console
```